Long sessions at Helen's game studio keep ending on the card `Your context window is full`. The studio uses Claude Desktop on third-party (3P) with an LLM gateway that sits behind a load balancer, and Helen, who runs the infrastructure, wants to know where to start.

The card means that compaction failed: the session asked for a summary to shorten the conversation, and that request didn't succeed. The reason is in the gateway's logs. Helen looks for the response to the session's last `POST /v1/messages` request before the failure and matches its error to a cause.

She finds a `504`. A timeout, a `504`, or a `524` on that request means that a proxy or load balancer on the route closed the summary response before it finished, so Helen turns to streaming and timeouts on those components.